**What is Desktop Commander, and what does it let Claude do?**

Desktop Commander is an extension listed on the Claude marketplace that gives Claude access to the files and the terminal on your local machine. Once it is added to Claude, you describe a technical task in natural language, and Claude can work with your filesystem and command line through the tools the extension provides. Its listing sums up the purpose in one line: "Build, explore, and automate on your local machine with access to files and terminal." Those three verbs, build, explore and automate, describe the kind of work Desktop Commander is meant for, all of it carried out on the user's own computer.